The `tools` parameter of a Claude API request renders at position 0 of the prompt, ahead of `system` and `messages`. Because prompt caching is a prefix match, a difference in the tool list affects everything that follows it. Code that assembles a different tool set for each user therefore leaves nothing cached across users, and it does so silently.

```python
tools=build_tools(user)  # set varies per user: no cross-user cache sharing
```